A product manager has been asked to design an editor so that each client can draw its own process step by step. He suspects it will grow too complicated to use, and he looks for a company that took another route.

Parcha did, according to its CTO, Miguel Rios Berrios. Parcha's AI product handles customer due diligence for fintechs and banks. In Anthropic's case study, Rios Berrios says a standing challenge was scaling the product to capture all the unique workflows of every fintech or bank, which limited the types of customers Parcha could serve.

The change came from adding the Claude Agent SDK to the platform. In his words, "our product can now adapt to each of our customers' unique needs on the fly, without the need to use a complex workflow editor." He says this lets Parcha unlock more use cases and customers than ever before.